`session_creation_rejected_error` is the failure recorded when a run of a Claude Managed Agents (beta) scheduled deployment can't have async tools, which the deployment requests for each run's session with `async_tools: {type: "enabled"}`. This error does not pause the deployment. If runs keep failing the same way, update the deployment to turn async tools off:

```json
{"async_tools": {"type": "disabled"}}
```